`production-ready-agent/seed/memories/tessaro.md` is a file in the anthropics/cwc-workshops GitHub repository. It is a seed memory entry for Deal Desk, a workshop app that puts a chat-first UI over a multi-agent M&A research team built on the Claude Managed Agents API. The entry, headed "Tessaro Controls - CLOSED (2024)", records a prior deal and the lesson drawn from it. It is meant for the memory store from which Deal Desk's coordinator agent reads prior-deal lessons. Tessaro Controls is fictitious, as are all companies and financials in the workshop.